**I've been avoiding the Claude SDK tool runner since I can't see how I'd tell which message is the final answer. How do people detect the last turn?**

The runner does that detection for you. As the beta SDK helper that calls the API, runs your tools and returns their results, it yields one assistant message per iteration. Iteration finishes when Claude stops calling tools, and whichever message was yielded last is the final response. Keep a reference to the latest message as you iterate and read it after the loop ends.

When you have no need to step through each turn, most SDKs also provide a one-shot variant. Depending on the language, its name is `runner.until_done()`, `runner.runUntilDone()` or `RunToCompletion()`.